**Email invitations on Claude Team and Enterprise**

Email invitations are sent from Organization settings > Members on Claude Team and Enterprise plans. Each pending invitation uses one of the organization's purchased seats. Inviting by email is the method that keeps an organization inside its purchased seat count. Invite links and organization discovery (a prompt to join that staff on the organization's domain see when they sign up) behave differently: after purchased seats run out, each new joiner through those routes can add a paid seat automatically.